Marta runs a small bakery and uses Claude to help reorganize her ordering spreadsheets. She often has to leave her desk to work the ovens, and she wants Claude to reach her when it has a question instead of waiting until she returns.

The /call Me plugin, listed in the Claude marketplace, addresses this. A plugin is an add-on to Claude, and this one lets Claude call or text her phone, either iPhone or Android, when it needs her. Whatever she says on the call or types in a reply comes back into the session, so Claude receives her answer without her going back to the computer.

One condition applies: the plugin needs the /call-me app. To set it up, Marta uses the "Add to Claude" link on the plugin's marketplace page and gets the /call-me app as well.